**When a Claude workspace action reaches further than one workspace**

A workspace is one part of a Claude Platform organization, yet some operations that appear local have a wider effect. Four cases are worth memorizing.

**Removing a member with the wrong filter.** On the Members page of the Claude Console, **Remove member** follows the **Workspace** dropdown. With a workspace selected, the person leaves that workspace. With **All** selected, the person leaves the organization. Set the dropdown, then use the row's **More actions** menu (three dots), **Remove member** and **Remove**. Organization admins and billing members can't be removed from workspaces while those organization roles are theirs.

**Archiving a workspace that organization-scoped keys use.** Archiving is permanent and, within seconds, archives each Developer API key created for the workspace. It also affects services whose keys are scoped to the organization, because those keys can't act in the workspace anymore. What remains is the deactivated workspace's historical data for reporting and its key list in the Admin API, where the keys show as archived.

**Archiving the Claude Code workspace.** Anthropic creates this workspace for members who sign in to Claude Code with a Console account. Archive it, and sign-in to Claude Code through Console billing stops for the organization's members.

**Opening the Console on Claude Platform on AWS.** API access there can be narrow: a request states its workspace in the `anthropic-workspace-id` header, and identity and access management (IAM) policies allow or deny it by the workspace's Amazon Resource Name (ARN). A Console session is broader. It covers the entire organization, and some of its pages bypass IAM checks.